The MCP Tunnels Helm chart (MCP Tunnels is in private beta) is installed after the Tunnels API token has been stored in an environment variable. A dedicated Kubernetes namespace is recommended for isolation.

```shell
# Paste your API token (input is hidden)
read -rs API_TOKEN && export API_TOKEN

helm install mcp-tunnel \
oci://us-docker.pkg.dev/anthropic-public-registry/charts/mcp-tunnel \
--version 0.1.0 \
--namespace mcp-tunnel --create-namespace \
-f values.yaml \
--set api.token="$API_TOKEN"
```

The token should be revoked once the install completes. Passing it with `--set` keeps it out of the values file, but Helm still records it in the release history, so it stays recoverable from the cluster until revoked.